Claude Fable 5.1 improved only modestly as its effort level rose on DeepResearch Bench II, a benchmark of rubric-graded research tasks. Anthropic measured these results on the 44 tasks that every setting answered and the judge fully graded:

| Effort | Score | Cost per task |
| --- | --- | --- |
| `low` | 60.2% | $3.85 USD |
| `medium` | 62.1% | $4.77 USD |
| `high` | 62.5% | $6.10 USD |

Moving from `low` to `high` added 2.3 points, with a 95% interval of 1.3 to 3.3.